`sudo openssl verify`, run with OpenSSL 3 in the deployment directory on the first host, is the Docker Compose check for a Claude Enterprise MCP tunnel that is switching to a certificate authority (CA) that setup added. It tests the stored server certificate, `data/tls.crt`, against the stored CA, `data/ca.crt`.

```bash
sudo openssl verify -no-CApath -no-CAstore -CAfile data/ca.crt data/tls.crt
```

An `OK` result lets the switch continue. With any other result, revoke nothing. Research preview tunnels are covered only on release 3.0.0 or later.